# Code review: a Terraform provider block for Claude Managed Agents on Amazon Bedrock

A pull request adapts an Anthropic Terraform provider block from a Claude API configuration to Amazon Bedrock. The job that runs it also exports `AWS_BEARER_TOKEN_BEDROCK`. This is the submitted, incorrect block:

```hcl
provider "anthropic" {
  platform        = "bedrock"
  aws_region      = "us-east-1"
  organization_id = var.organization_id
  profile         = "admin"
  workspace_id    = "wrkspc_01AbCdEf23GhIj"
}
```

**Remove `organization_id` and `profile`.** Neither is available with `platform = "bedrock"`. The same is true of `api_key`, `auth_token` and `base_url`, so don't substitute one of those.

**Use AWS credentials.** The provider signs its requests with credentials from the default AWS credential provider chain. If `profile` was meant to choose an AWS profile, the argument for that is `aws_profile`. Claude Platform on AWS (`platform = "aws"`) finds credentials the same way.

**Add `aws_account_id`.** It is required, along with `platform` and `aws_region`. Also confirm that the region you choose is one where Claude Managed Agents is available.

**Fix `workspace_id`.** On Bedrock it identifies an Amazon Bedrock project, so it takes `default` or an ID that starts with `proj_`. Omit it to get `default`. Check any ID yourself, because the provider doesn't verify that the project exists and doesn't create projects or IAM roles.

**Unset the variable in the job.** The provider stops when `AWS_BEARER_TOKEN_BEDROCK` is set, because Claude Managed Agents doesn't accept an Amazon Bedrock API key.

The corrected block:

```hcl
provider "anthropic" {
  platform       = "bedrock"
  aws_region     = "us-east-1"
  aws_account_id = "123456789012"
  workspace_id   = "proj_01AbCdEf23GhIj"
}
```